`output-styles/*.md` files in Claude Code define output styles, which are custom instruction sets that adjust how Claude works. Each file reads its configuration from YAML frontmatter at the top, and four fields are accepted there:

```
name
description
keep-coding-instructions
force-for-plugin
```

Other Claude Code file types, such as skills and subagents, have their own separate sets of frontmatter fields.